**Parsing session output for `advisor_tool_result` blocks and finding none. Did Managed Agents drop the advisor?**

It still has one, but you are looking for the delivery format of the other surface. Claude Platform offers the advisor, a model consulted for strategic guidance, in two places. On the Messages API it is a server tool, `advisor_20260301`, and the advice is returned in `advisor_tool_result` blocks. In Claude Managed Agents (beta) it is the `advisor` member of the agent's `multiagent` block, and the advice arrives through thread events: the primary thread gets an `agent.thread_message_received` event. Configuration differs too. The Managed Agents member takes only `type` and `model`, with no `max_uses`, `max_tokens` or `caching` fields.